"Client is not connected to any server" appears the moment Hana types a question into the Rust chatbot she is adapting for her bicycle shop's parts lookup. While refactoring, she had dropped the startup step.

The message comes from `process_query`, the method that handles one question in the Rust client of the official Model Context Protocol (MCP) tutorial, version 2026-07-28. It requires an active session, which `connect_to_server` stores on `MCPClient`, so Hana must call that method first. The opening of `process_query` shows the check:

```rust
let session = self
    .session
    .as_ref()
    .context("Client is not connected to any server")?;

let mut messages = vec![Message::user(vec![json!({"type": "text", "text": query})])];
let mut final_text = Vec::new();

let mut content = self.request_model(&messages).await?;
```

With a session in place, the history starts as one user message holding a text block with the query. The client's `request_model` method then makes the initial Claude API call with the tools.